**Q: Screenshots aside, what options does Claude have for getting text out of a webpage with the browser use tool, and when does each one make sense?**

The browser use tool (`browser_toolset_20260801`) offers three page-reading members, all executed by your application's own browser automation. `read_page` returns the accessibility tree as text, with a reference attached to each element. `find` takes a natural-language description and returns the elements that match it. `get_page_text` returns the page's visible text as plain text.

For an article, a documentation page, or anything else heavy on prose, `get_page_text` is the fit, since it prioritizes the main article content. The other two suit work that involves locating elements, because their output carries references to those elements.